**Q: A colleague mentioned that adding Firefox Control to Claude isn't enough, and that there's a second piece to install in the browser itself. Did they get that right?**

They did. The Firefox Control extension, listed in the Claude marketplace, requires a separate Firefox add-on component. It is available at this address:

https://addons.mozilla.org/en-US/firefox/addon/browser-control-mcp/

Note that the add-on's URL ends in `browser-control-mcp` rather than using the Firefox Control name. So there are two parts: the Firefox Control extension, which is an MCP (Model Context Protocol) server giving AI assistants access to Firefox, and the add-on installed in Firefox. The listing says to begin with the add-on, because its settings page provides a secret key that goes into the extension's configuration.